A museum's developer packaged a plugin for writing exhibit labels. Its check ended in an error, so he reread every sentence for something objectionable and now plans to have the check run once more.

The version's `content_scan` in the Plugins API on Claude Platform shows `status` `errored` with `reason` `scan_invalid_archive`. This means the scan refused the version's archive or could not process it, so it never checked what the files say. Running the scan again does not help.

He has to fix the archive by changing the files and storing a new version. Causes include very repetitive content and two file paths that differ only in letter case, Unicode normalization, or trailing dots and spaces. A plugin synchronized from Git might hold both `Read.md` and `read.md`, for example, and renaming one of them fixes that.